**Q: New here. Do I need an invitation to join the MCP Scientific Computing Interest Group, and when does it meet?**

No invitation is needed, because the Scientific Computing Interest Group of the Model Context Protocol (MCP) community is open to anyone. To take part, join the #scientific-computing-ig channel on the MCP Contributors Discord, at https://discord.com/channels/1358869848138059966/1540132675174535228. The group's meeting is called a Working Session, and its purpose is use-case sharing and technical discussion. There is no fixed schedule in the initial charter of 2026-08-24, which marked both the frequency and the duration of the Working Session as TBD (to be determined).